The tunnel's page in **Organization settings > Tunnels** shows the starting point for migrating an MCP tunnel in Claude Enterprise. Reading it comes first, because the steps for reaching the current release depend on what the tunnel runs now, and the wrong steps can cut it off. A tunnel needs migrating in two cases: it doesn't run one of the supported releases, or it needs a later release than the one it has.